**Q: An older helper script I inherited checks `CLAUDE_HELPER_MANUAL_RUN`. Should I copy that pattern into the new credential helper I'm writing for Claude Desktop on 3P?**

No, branch on `CLAUDE_HELPER_CONTEXT` in new scripts. `CLAUDE_HELPER_MANUAL_RUN` is a legacy variable, kept for scripts written before the context variable existed. Claude Desktop on 3P still sets `CLAUDE_HELPER_MANUAL_RUN=1` when `CLAUDE_HELPER_CONTEXT` is `setup-test`, the value used for the in-app configuration window's connection test.

`CLAUDE_HELPER_CONTEXT` is set on every run of the helper, the executable that prints the inference token, and it also has the values `interactive`, `mid-session-refresh`, `scheduled-task`, and `background`. The equivalent check in a new shell script is:

```sh
if [ "$CLAUDE_HELPER_CONTEXT" = "setup-test" ]; then
  echo "connection test" >&2
fi
```